**400 error after switching my thinking code to claude-sonnet-5-5**

*I've always enabled extended thinking with `thinking={"type": "enabled", "budget_tokens": 1024}`. After changing the model name I get a 400. Is my budget too small?*

The size of the budget isn't the problem. Claude Sonnet 5.5 does not accept that legacy form at all, so any `{"type": "enabled", "budget_tokens": N}` request returns a 400 `invalid_request_error` with this message:

```
"thinking.type.enabled" is not supported for this model. Use "thinking.type.adaptive" and "output_config.effort" to control thinking behavior.
```

Switch to adaptive thinking, where the model decides how much to reason, and steer it with an effort level. In the Python SDK:

```python
client.messages.create(
    model="claude-sonnet-5-5",
    max_tokens=16000,
    thinking={"type": "adaptive"},
    output_config={"effort": "high"},
    messages=[{"role": "user", "content": "Explain quantum computing."}],
)
```